When every OpenTelemetry log, metric and span from Claude Desktop on 3P (third-party deployments) should carry additional labels, an administrator supplies them as name and value pairs. Supplying `service.name` this way affects Code sessions and nothing else. Supplying `enduser.id` makes that value win over the identity of the signed-in user. The object that holds these pairs is `otlpResourceAttributes`, which appears in the app as "Resource attributes" and is supported from version 1.5354.0.